When Claude calls fail, a driving-theory quiz app passes the failed response to a typed helper that decides what message to show learners. The developer expects the upgrade to the `anthropic` Python SDK 1.x to force a rewrite of all this error handling.

Far less changes. `APIStatusError.response` and `APIConnectionError.request` now hold objects from `httpx2`, the fork of `httpx` that 1.x uses, and their attributes are identical to the old ones. Code that reads those attributes keeps working untouched. The edits are limited to `isinstance` checks and annotations that name the old classes:

```python
import httpx2

def describe_failure(response: httpx2.Response) -> str:  # was httpx.Response
    ...

def describe_attempt(request: httpx2.Request) -> str:  # was httpx.Request
    ...
```

A search for `httpx.Response` and `httpx.Request` in the error-handling code finds the lines that need the new names.